A gcloud access token, a project in `$ANTHROPIC_GOOGLE_CLOUD_PROJECT` and a destination ID in `$DESTINATION_ID` supply this curl command, which permanently removes a Claude telemetry destination:

```bash
curl https://claude.googleapis.com/v1/projects/$ANTHROPIC_GOOGLE_CLOUD_PROJECT/locations/global/claudeOrganization/invoke/v1/organizations/telemetry_destinations/$DESTINATION_ID \
    -X DELETE \
    -H 'anthropic-version: 2026-10-21' \
    -H "Authorization: Bearer $(gcloud auth application-default print-access-token)"
```

The shell runs gcloud inline and inserts the resulting token into the `Authorization` header. This is how Delete a Telemetry Destination is called on Google Cloud (Anthropic managed).